# Decision guide: unfiltered or group-scoped activity summaries

The Claude API's beta Get Activity Summaries endpoint, `GET /v1/organizations/analytics/summaries`, gives Claude Enterprise organizations a daily activity series when called with a `read:analytics` key. It can describe the whole organization, or only the members of chosen RBAC groups when `filter[]=rbac_group_id:{id}` is added. The question being answered decides which form to use.

| Question | Request to send |
|---|---|
| How many seats are assigned and invites pending? | Unfiltered |
| What are the adoption rates? | Unfiltered |
| How many users were active across the organization? | Unfiltered |
| How many members of one group were active? | One `filter[]` entry |
| How many members of any of several groups were active? | Repeated `filter[]` entries, ORed, 100 at most |
| Can the series be filtered by another dimension? | No, `rbac_group_id` is the only one supported |

**Send no filter for seats and adoption.** Besides `starting_at` and `ending_at`, a daily entry has `assigned_seat_count`, `pending_invite_count`, `daily_adoption_rate`, `weekly_adoption_rate` and `monthly_adoption_rate`. Seat and invite figures are org-wide, so a group filter makes them null, along with the adoption rates derived from them.

**Add a filter for group activity.** A scoped series is re-aggregated from member-level activity for every day in the range. Read `daily_active_user_count`, `weekly_active_user_count` and `monthly_active_user_count` from those rows.

**Consider membership changes.** The filter matches anyone who held the group at any moment of a given UTC day, a rule called time-of-usage attribution. A person who moves from one group to another during a day matches both groups for that day, so adding up separate per-group requests can count that person twice.